**`jwks_polling_disabled` in Update Federation Issuer**

`jwks_polling_disabled` is an optional boolean in the body of the Claude API's Update Federation Issuer endpoint, which edits a registered external OIDC identity provider. Only `false` is accepted, and its purpose is to re-enable JWKS (JSON Web Key Set) polling after the system has paused it. Pausing happens automatically, and a request that sends `true` is rejected.

```json
{"jwks_polling_disabled": false}
```